**`./workshop breakout 00-warmup`**

This command runs the warmup breakout in Anthropic's agent-sdk-workshop repository:

```bash
./workshop breakout 00-warmup
```

The warmup is the company-briefing agent from the workshop's guided demo, assembled from tool categories, sub-agents and an editable system prompt. Use the command first with the starting config, then again after changes such as removing `"memory"` from `TOOL_CATEGORIES` or emptying `SUBAGENTS`, to see how the agent's behavior shifts.